**Broken follow-up calls after a truncated Fable 5 stream**

Unparseable JSON or a failing next request can follow when Claude Fable 5's safety classifier cuts off a streamed response and the leftovers are carried forward. The JSON problem comes from a tool call that was interrupted partway. The failing request comes from passing along reasoning that a different model produced. To avoid both when falling back to Opus 4.8, drop any `tool_use`, `thinking` or other blocks positioned before the fallback.